**Q: Is it true that Anthropic's own lawyers vetted Wordsmith? I'm trying to work out whether large public companies use it.**

Yes, that's what Anthropic's Claude case study reports. It says the platform from Wordsmith, which builds AI-powered legal technology for in-house legal teams, has passed stringent security reviews, including an evaluation by Anthropic's own legal team. On the customer question, the case study says Wordsmith's platform serves organizations ranging from major UK PLCs (public limited companies) to NASDAQ-listed companies. It credits the combination of technical capability and enterprise-grade security with letting legal teams deploy AI assistance across their entire workflow while maintaining compliance standards.